**My scheduled task in Claude Desktop's Code tab used to start my dev server in the Browser preview. Now it doesn't. And wasn't there an "Always allow" button?**

Both behaviors changed in August 2026. First, Claude Desktop v1.26832.0 (2026-08-06) removed the "Always allow" option for dev server starts in the Browser preview. With that release, every new server start asked for approval, and a server that had crashed asked again instead of restarting silently.

Then v1.28929.0 (2026-08-11) removed the ability of scheduled-task runs and other unattended Code sessions to start dev servers in the Browser preview at all. That explains your scheduled task. For all other sessions, the same release reduced the prompting: you approve each distinct dev server command once, not on every start.